Fable, Mythos, Opus, Sonnet and Haiku are the model families that work with the Claude Managed Agents session event stream (beta). The supported IDs are:

- **Fable:** `claude-fable-5-2`, `claude-fable-5-1`, `claude-fable-5`
- **Mythos:** `claude-mythos-5-2`, `claude-mythos-5-1`, `claude-mythos-5`, `claude-mythos-preview`
- **Opus:** `claude-opus-5-6`, `claude-opus-5-5`, `claude-opus-5`, `claude-opus-4-8`, `claude-opus-4-7`, `claude-opus-4-6`, `claude-opus-4-5-20251101`
- **Sonnet:** `claude-sonnet-5-6`, `claude-sonnet-5-5`, `claude-sonnet-5`, `claude-sonnet-4-6`
- **Haiku:** `claude-haiku-5-5`, `claude-haiku-4-5-20251001`

Opus has the most entries with seven, and Haiku has the fewest with two.